# Decision guide: audience, hosts and paths for a Claude Tag authorization server

Connecting your OAuth 2.0 authorization server to Claude Tag involves four choices in the **Connect an authorization server** dialog.

**Which audience should Claude's identity token carry?** Normally it is the server's issuer identifier (its `iss` value), entered in **Issuer URL** as an HTTPS URL on the same host as the **Token endpoint**. For `https://auth.example.com/oauth2/token`, an example is `https://auth.example.com`. An empty **Issuer URL** suits only a server that requires the token endpoint URL as the audience. The **Audience** row confirms the outcome.

**Does the returned token need narrowing?** Both fields for this are optional. **Resource** takes an absolute URI for the target API, such as `https://api.example.com`, and **Scope** takes scopes separated by spaces.

**Are the APIs on a different host from the token endpoint?** If so, add them in **Allowed API hosts**, where a wildcard in the leftmost label matches any subdomain, then choose or create a bundle in **Access bundle** and click **Connect server**.

If an entry or wildcard would cover the token endpoint's own host, the endpoint's address must have a folder of its own, like `/oauth2`. List the paths that Claude may use, such as `/graphql`, under **Allowed API paths**. Each listed path includes everything beneath it and can't overlap the token endpoint's folder. Write paths without wildcards, because `*` matches only a literal `*`.

**Will access be narrowed later?** The connection's **Edit connection** dialog has **Path prefixes** for limiting it to certain paths. When **Allowed API paths** were listed, the prefixes can't allow anything outside them: with only `/graphql` listed, a prefix can't open `/orders`. An asterisk is literal in that field too.